**Q: We've run Bitly across several teams for years. Does the Claude plugin expose anything at the account level, or is it strictly one link at a time?**

The Bitly plugin for Claude goes beyond single links, with six tools named for users, organizations and groups:

- `get_user`
- `get_organizations`
- `get_groups`
- `get_group_details`
- `get_group_short_links`
- `get_group_short_links_sorted`

One tool is named for the user and one for organizations, while the other four refer to groups. Two of those four concern a group's short links, with `get_group_short_links_sorted` being the sorted counterpart of `get_group_short_links`. Every name in this set starts with `get_`.